**From desktop activity to a running agent: the Tsukumo Labs pipeline**

Tsukumo Labs Inc. converts opt-in desktop traces into reviewed specs, and those specs run as Claude-powered agents. The process can be read as four stages.

1. **Traces.** The input is a record of desktop activity, collected on an opt-in basis. This activity is noisy and spans multiple apps.
2. **Segmentation.** The activity has to be divided into stable patterns.
3. **Reviewed specs.** The traces are turned into specifications, and these are reviewed.
4. **Agents.** The specs run as agents powered by Claude.

The stages are not equally difficult, according to the description of the company's Code with Claude session, "The last mile is the spec." It identifies the second stage, segmenting noisy cross-app activity into stable patterns, as the hard part. It also says that this was the one wall the company kept hitting after six months of enterprise AI work in Japan.

Beyond the company's own case, the description argues that most Claude-powered products are limited by something that comes before prompting. In its words, the bottleneck "isn't the model or the harness, it's the missing observation layer upstream of every prompt." The harness here is the software around the model that runs it.

On the Code with Claude agenda, the session was listed as a Japanese-language presentation on the Founder stage, with Tsukumo Labs' Sumiki Hori and Hitoshi Tsuyuki as speakers.